The effect of Claude Desktop's `deploymentMode` key (since version 4.16336.0) depends on where it is set. In an MDM (mobile device management) profile, the value `3p` or `1p` blocks a move to an Admin Console organization, meaning an organization that configures Claude Desktop in the Admin Console. In a user's own saved configuration, the user can change the value.